Drawing an architecture diagram for a logistics firm, Kwame reaches the box where Claude looks things up on the web. He has to show where the search requests travel and whether an outside search company receives them.

For the AWS Web Search plugin from the Claude marketplace, the listing gives the path. Searches run through an AgentCore Gateway, the gateway used with Web Search on Amazon Bedrock AgentCore, and that gateway sits in the user's own AWS account. The listing also states that "queries are served inside AWS rather than sent to a third-party search engine." The results come from a web index that Amazon operates. Kwame therefore draws the gateway inside the firm's AWS account, shows the queries being served within AWS, and adds no arrow to a third-party search engine.